**Q: Is there a special activation flow in the Admin API for customer-held buckets? We've only ever activated our own.**

No special flow exists. With Enterprise Frontier Safeguards (EFS) on Claude Platform, you activate a customer's bucket through the Admin API the same way you activate your own. What differs is the trigger: wait until the customer confirms that they ran the setup.

For an Amazon S3 bucket, activate after that confirmation. For a Google Cloud Storage bucket, wait 10 minutes after the confirmation so the grants take effect, and then activate. Authenticate with the credential for these storage requests, not the one that you use for customer onboarding calls.